Two separate roles apply to a prompt template in the Model Context Protocol (MCP). The server authors it, defining the messages and instructions it contains. The user chooses the moment it gets used, by explicitly picking it from what the server has exposed through the client. Because the decision to invoke a prompt is meant to rest with the person, MCP calls prompts user-controlled, even though the user does not write their content.